Directory skills, meaning skills you added from the skills directory in claude.ai or the Claude desktop app, come off your list when you remove them. The step is reversible, because you can add the same skill back later by browsing the directory and selecting **Add** on it. Skills from other origins behave differently on removal: one you created or uploaded is deleted, and one shared directly with you is turned off and stays listed.